`requestInit` (TypeScript), `HTTPClient` (Go), and `http_client` (Python) all do the same job when a Model Context Protocol (MCP) server is wrapped as custom tools for Claude Managed Agents (beta): they are what you configure and give to the MCP transport so that credentials reach the server. The remaining languages use `AdditionalHeaders` in C#, `.customizeRequest()` in Java, `headers` in both PHP and Ruby, and `.custom_headers()` in Rust.